**Design note: where each secret lives in our self-hosted Claude Managed Agents cluster**

Our Kubernetes deployment of self-hosted Claude Managed Agents handles three kinds of secret, and each one has its own mechanism.

**Vault credentials.** These are credentials that agents use with outside systems. The server can store them in a secret manager, chosen from HashiCorp Vault, Azure Key Vault, AWS Secrets Manager or Google Cloud Secret Manager. We run on AWS, so we pick AWS Secrets Manager.

**Secrets for commands in the sandbox.** Some agents run commands that call a service. We use environment variable credentials for them: what sits in the sandbox is a placeholder, and the egress gateway substitutes the real value in the agent's requests.

**The agent identity signing key.** The server uses this private key to sign tokens that tell an MCP server or gateway which agent is calling. We compared three options.

1. *A key file.* On Kubernetes the file is loaded into a Secret with the command below, and the server chart's values file gets `server.agentIdentity.secretName` set to `cma-agent-identity`.

```bash
kubectl -n cma-server create secret generic cma-agent-identity --from-file=agent-identity/signing-key.pem
```

2. *The `key_secret` setting.* It uses our secret manager, so the private key stays out of files.
3. *The `kms_key` setting.* It also avoids files, and it works with AWS KMS or Google Cloud KMS.

**Decision.** We choose `key_secret`, because we already operate a secret manager for vault credentials and prefer not to handle a key file.